**Checking the edit, the breaks and the quality, in that order**

Three questions follow any change meant to stop a Claude API harness from invalidating `thinking` blocks on Claude Fable 5.1 or another preserved-thinking model. Whether the edit is gone is answered first, by the `prefix_diff.py` pair diff of the first-break requests. How the share of broken conversations and the turn of the first break compare with the last kept state is answered next, by replaying the same conversation slice through the probe, and only when that pair shows no edits. Whether quality moved is answered by the eval, provided one exists and the change can affect behavior.